**Do `redacted_thinking` blocks stay when I clean up after a binding error?**

*I'm writing a repair function for the Claude API's "bound to a different conversation" 400. It deletes the block at the reported position. The redacted ones seem harmless, so I keep those.*

Your function removes too little. The position in the error marks only the first failing block. Start there, delete that block, and then delete every `thinking` block and every `redacted_thinking` block that comes after it. That covers the remainder of the same message and all later messages.

Retry with the cleaned history, and make sure the stripped blocks stay out of later requests too. In practice, save the cleaned version so that reloading the original transcript doesn't bring them back.